**Locating what the user said in a session's events**

When a user asks an agent "Where is my order #1234?", that question shows up among the session's events as a block, `{"type": "text", "text": "Where is my order #1234?"}`, inside a `content` array. The surrounding event object also carries an identifier such as `sevt_011CZkZGPp1iBcp4kaQSihUm` in `id` and a timestamp such as `"2026-03-15T10:00:00Z"` in `processed_at`. In results from the List Events endpoint of the Claude Managed Agents beta API, such an object has the `type` value `"user.message"`.